`/claude-api hillclimb` asks in Step 0 whether the eval runner retries failed cases, and a yes leads to two checks before any tuning of the Claude-powered app begins. The first establishes which attempt supplies the grade, transcript and usage that land in the results. The second confirms that retry attempts appear in cost accounting, where they must not be silently absorbed.